**Version, beta and workspace headers on a user profile action URL request**

A request for a user profile's Verification Portal link on the Claude API can carry a version string, an array of beta values and a workspace ID string as headers, and each of the three is optional. The version goes in `anthropic-version`, the array of `AnthropicBeta` values goes in `anthropic-beta`, and the workspace ID goes in `anthropic-workspace-id`. All three apply to Create Action URL, an endpoint of the beta user profiles API.